**Sensitive keys that apply with no prompt**

A key such as `inferenceCredentialHelper` or `inferenceVertexCredentialsFile` takes effect in Claude Desktop with no approval step when device management delivers it. The identical key can trigger a request for approval when it arrives in the JSON that an organization's bootstrap server returns. The reason is that Claude Desktop's user consent check is limited to bootstrap-delivered values and does not extend to settings supplied by device management.